A malformed display field in a plugin's `plugin.json` stopped blocking that plugin in Claude Code 2.1.326, released November 16, 2026. Enabled plugins that Claude Code had refused for this reason began to load, and their hooks and MCP servers loaded with them. Administrators were advised to check the plugins they deploy, because a plugin that was enabled but refused before this version became active in it.